# Code review: permission keys in a repository's Claude Code settings

**The change.** A pull request adds this file at `.claude/settings.json`, the shared project settings for Claude Code. Its description says the goal is a session that never stalls, and it proposes a follow-up allow rule so Claude can write to a sibling folder, `../shared-fixtures`.

```json
{
  "permissions": {
    "defaultMode": "bypassPermissions",
    "denyInsteadOfPrompting": true,
    "blockWritesOutsideWorkingDirectories": true
  }
}
```

**Comment on `defaultMode`.** This key sets the permission mode for new sessions, and `bypassPermissions` runs everything without asking. From a project or local file, though, the value does nothing on v2.1.257 or later, and the same file restriction applies to `auto`. Earlier versions took `bypassPermissions` from any file. Whoever wants either value should set it in `~/.claude/settings.json`. Even there, `deny` rules keep blocking calls, because permission rules layer over every mode.

**Comment on `denyInsteadOfPrompting`.** This key (v2.1.319 or later) denies calls that would otherwise wait on a prompt, but a repository can't set it. Claude Code takes it from user settings, managed settings, or `--settings`. Changing it to `false` in one of those would not cancel a `true` in another, since `false` means the same as unset.

**Comment on the write block.** This line is fine in a project file on v2.1.314 or later. The planned allow rule won't help, because no allow rule gets Claude's file tools past this block or past `blockReadsOutsideWorkingDirectories`. Make the folder a working directory instead, either with `/add-dir ../shared-fixtures` in the session, with the flag below, or under `additionalDirectories` in user or managed settings.

```bash
claude --add-dir ../shared-fixtures
```